**Timeline: spend controls in Claude Enterprise before, on and after July 2, 2026**

**Before the announcement.** Anthropic already gave Claude Enterprise organizations four kinds of control:

- spend caps at every level;
- access and model routing;
- a usage analytics dashboard, with exports and an Analytics API;
- effort controls.

**On July 2, 2026.** Anthropic announced new analytics and cost controls and called them the newest additions to a control surface that it had been building on for months. The Analytics API, the programmatic route to usage and cost data, gained new endpoints that track plugin adoption and artifact creation. Anthropic also stated that skills report their own usage and cost.

The announcement covered individual users as well as admins. An admin can extend usage visibility to a user, who then sees cost, breakdowns by product and by model, and progress against spend limits. Anthropic's stated purpose is that no one hits a surprise cutoff. Trends over time are visible too, showing a user the products, models and skills that they rely on most and the spend that this activity adds up to.

**As spend climbs, for a user working under these controls.**

1. At the 75% threshold, the user receives an in-app notification.
2. At the 95% threshold, the user receives another.
3. To get more room, the user can request a limit increase directly from their admin, and can do so without leaving Claude.